Moving a Claude Enterprise organization from Standard and Premium seats, which have per-seat usage limits, to usage-based billing begins with getting in touch with Anthropic. Under usage-based billing, the seat fee covers access and usage is charged at standard API rates. An organization interested in that change, bearing in mind that its seat-based model cannot run past the next contract renewal, contacts the Sales team through claude.com/contact-sales or speaks to its Anthropic Contact.